**Installing the Claude Security plugin**

The Claude Security plugin is installed from inside Claude Code with one command, which the Claude Security plugin docs also show:

```
/plugin install claude-security@claude-plugins-official
```

Pull request review, the plugin's beta feature that runs in GitHub Actions, has a setup step of its own. For that feature, the user adds the workflow file to their repository.